# Troubleshooting: "Where do I sign Anthropic's DPA?"

**Situation.** You are a customer of one of Anthropic's commercial products, such as the Claude API or Claude for Work, and you are looking for the way to view and sign Anthropic's DPA, the Data Processing Addendum.

**Explanation.** The DPA is automatically part of Anthropic's Commercial Terms of Service. Acceptance works through those terms: at the moment you accept the Commercial Terms of Service, you accept the DPA too. The addendum is also available to view if you want to read its text.

**A related question: "What about the SCCs?"** SCCs means Standard Contractual Clauses. Anthropic's DPA comes with them, and it is the DPA with SCCs that the Commercial Terms of Service incorporate.

**What to check.**

1. Confirm that you have accepted Anthropic's Commercial Terms of Service. If so, you have accepted the DPA with its SCCs.
2. Confirm how you access Claude. Use that goes through a third-party platform or service provider is governed by that platform's own terms of service, so those are the terms to consult for such use.
3. Confirm that the product is a commercial one. This entry does not cover consumer products such as Claude Free and Claude Pro, which Anthropic treats in separate guidance.